Zoom granular OAuth scopes, the fine-grained scopes for new apps, follow a four-part format given by the zoom-oauth skill in the partner-built Zoom plugin (anthropics/knowledge-work-plugins):

```
<service>:<action>:<data_claim>:<access>
```

The service is a value such as `meeting`, `webinar`, `user` or `recording`. The action is `read`, `write`, `update` or `delete`. The data_claim is a data category, for example `participants` or `settings`. The access part is empty for user access, or else `admin` or `master`. The skill's example is `meeting:read:list_meetings:admin`.